**Q: I was about to delete my local copies since everything's uploaded to the Claude Files API. I can just pull the originals back down later, can't I?**

Keep your local copies, because you can't. Files that you upload to the Claude Files API cannot be downloaded, and the upload response shows this with `"downloadable": false`.

Downloading works only for files created by skills or by the code execution tool. If you upload a dataset and the code execution tool makes a chart from it, the chart can be downloaded and the dataset cannot.

Your uploaded files remain usable in other ways. You can reference them by `file_id` in Messages requests and manage them with the list, retrieve and delete operations.